Defining tools, resources and prompts with MCP is taught in one stretch of the Claude Academy course "Claude with Amazon Bedrock". The client side appears there too, in lessons on MCP clients, implementing a client and prompts in the client. Project setup, the server inspector and accessing resources have lessons as well. The part takes its title from what MCP stands for: "Model Context Protocol".